**Finding out which plugin skipped a mod's hook**

A Claude Code mod's hook can be skipped by a plugin that runs ahead of the mod. An author trying to learn whether this happened, for which event, and because of which plugin has a place to look. When a plugin that runs first skips the hook, Claude Code states it in the transcript, identifying both the event and the plugin by name.